**Q: I work in recruiting, not venture capital. The Specter plugin for Claude is only meant for investors, right?**

No. Investing is one of three uses that Specter names in its Claude marketplace listing. The listing's wording is "Find your next investment, identify promising hires, or build a targeted prospect list." Hiring therefore appears alongside deal-finding and prospecting as an intended purpose. Specter is a company discovery and research plugin that draws on its proprietary data and live signals about companies, founders and investors. For a recruiter, the relevant parts of the listing include exploring talent moves, finding contact details and building lists of people, all within a Claude conversation.